**What changes when Claude's tool input is no longer buffered**

By default, the Claude API holds back each tool-input parameter, validates it, and only then emits `input_json_delta` events for it on the stream. Setting `eager_input_streaming: true` on a user-defined tool removes that step, so fragments arrive as they are generated. The price is that the API stops validating and coercing the parameter. One exception applies: on Claude Opus 5.6 and Claude Sonnet 5.6, a tool that also sets `strict: true` is still checked.

Two kinds of damage can then show up in the accumulated `partial_json`, the text that the fragments add up to. It may end mid-parameter because the response reached `max_tokens`, or it may be invalid JSON that the model emitted. Invalid JSON of this kind is not a product of eager mode. Under buffering, the server would have delivered the same broken parameter as one string value; eager mode shifts the failure to the client.

Neither kind reliably raises an error. The Python and TypeScript SDKs assemble the fragments with a tolerant partial-JSON parser, which ends a string early at an unescaped inner quote and drops trailing garbage. The result is often a shortened object that looks healthy.

Two checks therefore come before any tool runs:

1. **The stop reason.** Tools run only when `stop_reason == "tool_use"`. Any other stop can interrupt a `tool_use` block mid-input, and since the remains usually parse as a valid partial object, this check is the one that detects truncation.
2. **The schema.** The parsed input is validated against the tool's schema. In the beta tool runners, TypeScript `betaZodTool` does this through Zod, and Python `@beta_tool` does it for a function with typed parameters. Both refuse to call `run` on input that fails.